The team behind a code-review bot tuned their request carefully, choosing an effort level and a thinking type for the main Claude model. They also let a second model step in whenever the first declines. Their monitoring watches for errors to catch any setting that the second model can't honor, and it has never fired.

Silence proves nothing here. In server-side fallback, the Claude Messages API beta that retries a refused request on another model, a fallback model that lacks the request's effort level, thinking type, or fast mode uses its own default. No error is raised.

To spot the reviews where this may have happened, the bot can look for a `fallback_message` entry in `usage.iterations`, which means a fallback model ran. A team that wants a model it has tested can name up to three in `fallbacks`, each one among the requested model's permitted fallback models.